**`mrtr_roots` and `mrtr_edge` in the MCP Inspector's MRTR showcase**

`mrtr_roots` and `mrtr_edge` are tools in the MCP Inspector's `test-servers/configs/mrtr-showcase-http.json` test server, a modern-era (2026-07-28) server that demonstrates multi-round tool results (MRTR), in which a tool returns `input_required` before completing. `mrtr_roots` embeds a `roots/list` request. The Inspector answers it silently from the configured roots, so no modal opens. `mrtr_edge` runs two rounds: first one carrying only `inputRequests`, then one carrying only `requestState`.